The GitHub repository at https://github.com/modelcontextprotocol/servers is a place to find hundreds more MCP servers, which are servers that provide access to services and tools through the MCP protocol. It extends the selection beyond the example remote MCP servers that Anthropic lists for developers using the MCP connector API with Claude. Users should connect only to remote servers they trust.